**Halting a Managed Agents turn in progress**

To halt a turn that is running in a Claude Managed Agents session, a client sends the session a `user.interrupt` event. After the agent winds down, `session.status_idle` arrives on the event stream, and that is the signal for the interface to return to its ready state. In the road trip planner quickstart, at `managed-agents/roadtrip-planner` in anthropics/claude-quickstarts, this sequence is what the Stop button triggers with its POST.